Ingrid's Model Context Protocol (MCP) server ships through a package registry that her language community uses. A package registry is a service, like npm or PyPI, that hosts code and binaries. When she checks the package types that the MCP Registry supports, hers is missing.

The MCP Registry, the official metadata repository for public MCP servers (currently in preview), holds metadata that points to packages on supported registries. More package registries may be supported in the future, based on community demand, though that is a possibility and not a commitment. Ingrid knows her ecosystem's tooling well and would like to build the support herself. The way to start is to open an issue on the GitHub repository at github.com/modelcontextprotocol/registry.